The Zoho Invoice MCP connector in the Claude marketplace is described in its listing as able to automate invoicing and related financial operations. That capability carries a condition: the connector must have the required permissions before it can automate this work for an AI assistant such as Claude.